**Uploaded files can persist in a ZDR organization**

Files sent to the Claude API's `/v1/files` endpoint are kept until they're explicitly deleted or reach their configured expiration. That policy also governs them for organizations on legacy zero data retention (Legacy ZDR) or the beta Enterprise Frontier Safeguards ZDR (EFS ZDR), because data handled by an ineligible feature falls outside those arrangements. Barring a contrary note in the Details column, the API can't be trusted to stop such a feature under either ZDR arrangement or under HIPAA readiness. The eligibility tables flag these features with "No".